**Public key / Private key** is the client authentication option to select on an Okta service app for a keyless setup of Claude API Workload Identity Federation. The option corresponds to `private_key_jwt`, and it is completed by registering the workload's public JSON Web Key (JWK) with the app. Okta also supports a client secret for this purpose, but that alternative applies only when the workload's environment can store the secret securely.